**Jump and Nevis connectors**

Jump, an AI platform for financial professionals, has a connector in Claude for Financial Advisors that gives Claude client context (meetings, documents, tasks) and Jump-built skills that prepare next steps for the advisor's review. Nevis, an AI platform for wealth management, has a connector in the same Anthropic suite that draws on client information from meetings, documents and communications to support meeting prep and follow-up in Claude.